A backup utility at a publishing house saves its place on Friday evening and resumes on Monday. No error appears, yet a few of the oldest conversations are missing from the result. The utility pages through the Compliance API local session list (`GET /v1/compliance/apps/sessions/local`, sessions on users' machines) for a Claude Enterprise organization, and its saved place is a `next_page` token, the list cursor.

A walk through that list should finish within 24 hours of its start. An older cursor is still accepted, which is why nothing failed. It is, however, re-evaluated against the current retention boundary, so sessions whose oldest retained activity is about to age out of the retention period can be skipped.

The utility should complete each walk inside a day. Setting `limit` to its maximum of 500 cuts the number of requests, and bounding each walk with `created_at` filters keeps it short.